**Our company has a parent organization with several linked orgs. Can one key read plugin shares in a child org?**

It can, if it is the right kind of key. On List Plugin Shares in the Claude Plugins API (Claude Enterprise only), a `read:org_audit` or `read:compliance_org_data` key that was created for all of a parent organization's linked organizations may pass the `organization_id` query parameter. The request then reads that child organization in place of the one where the key was created.

Give the value as the organization's UUID or as its `org_`-prefixed ID. Anything in neither format gets a 400. A 404 comes back when the organization is not a child of the key's parent, or when the Plugins API is not available there. The `read:compliance_org_data` scope works only while the Compliance API is enabled.